**Our Claude Code marketplace entry sets both `ref` and `sha`, and someone is about to delete that release branch. Will installs break?**

That depends on the git host. With both fields set on a `github`, `url`, or `git-subdir` plugin source, Claude Code checks out the commit in `sha`. On most hosts, including GitHub, GitLab, and Bitbucket, installation therefore still succeeds after the branch or tag named by `ref` is deleted upstream, provided the commit remains reachable from the repository.

Some servers don't support fetching commits by SHA, and AWS CodeCommit is one of them. There the `ref` must still exist and the pinned commit must be reachable from it, so keep the branch in place if the plugin is hosted on such a server.